# Decision guide: where to take a Claude Code security or trust question

Anthropic has separate destinations for reporting a security problem and for reading about trust and safety. The right one for a Claude Code user depends on whether the user has something to report or something to look up.

**You found a security vulnerability.** Go to HackerOne, the service through which Anthropic runs its security program. Submit the report with the form at https://hackerone.com/4f1f16ba-10d3-4d09-9ecc-c721aad90f24/embedded_submissions/new.

**You want more information on trust and safety.** Two Anthropic sites offer it. One is the Anthropic Trust Center at https://trust.anthropic.com. The other is the Transparency Hub at https://www.anthropic.com/transparency.

**You want to know which authentication methods your use case permits.** Contact Anthropic sales.

| Your need | Destination | Address |
|---|---|---|
| Report a vulnerability | HackerOne submission form | https://hackerone.com/4f1f16ba-10d3-4d09-9ecc-c721aad90f24/embedded_submissions/new |
| Read trust and safety information | Anthropic Trust Center | https://trust.anthropic.com |
| Read trust and safety information | Transparency Hub | https://www.anthropic.com/transparency |

As an example, a developer who notices a security flaw while running Claude Code files it through the HackerOne form. A colleague who only wants background on trust and safety at Anthropic has nothing to file, and starts at the Trust Center or the Transparency Hub.